**Messages about an entry `on your PATH`**

A message about an entry `on your PATH`, such as `entry 2 of 9 on your PATH is empty (a stray colon)`, means that the entry blocks a Claude Code watch, Claude's ongoing work on a pull request. Remove it or write it as a full path. Edit `PATH` in your shell's profile or Windows environment variables, and in any `env` block of your Claude Code settings that sets `PATH`. On native Windows, also delete the line adding the entry, such as `./node_modules/.bin`, from any hook, `~/.bashrc`, or `~/.bash_profile`. Then quit Claude Code, start it from a new terminal, and type `/steward`.